**Default Google OAuth scopes in Claude Desktop on 3P, and how to change them**

When users sign in with Google inside Claude Desktop on 3P, the app's default OAuth scope is cloud-platform on Vertex AI (Google Cloud's Agent Platform) and claude.api otherwise. An administrator who needs a different set of scopes can replace the default with a list separated by spaces. The configuration key for that override is `inferenceVertexOAuthScopes`, a string that the app has accepted from version 1.2581.0 onward.